Whether an organization can change a Plugin's installation setting through the API depends on what kind of organization it is. A Claude Platform (Claude Console) organization has no access, and neither does an organization with HIPAA readiness turned on. Access is limited to Claude Enterprise organizations. These limits apply to the Claude Plugins API as a whole, so they also cover its Set Plugin Installation Setting endpoint.